`response.content[-1]` is the last content block of a `client.messages.create` result in the Anthropic Python SDK. The Claude Cookbook "Tool choice" notebook inspects its `type` to learn what Claude Haiku 5.5 did under `tool_choice={"type": "auto"}`, the setting that makes tool calls optional. A type of `"text"` means Claude answered without a tool, and `"tool_use"` means Claude wants to use one. The type check matters because Haiku 5.5 may return thinking blocks before the `tool_use` block.

```python
last_content_block = response.content[-1]
if last_content_block.type == "text":
    print("Claude did NOT call a tool")
    print(f"Assistant: {last_content_block.text}")
elif last_content_block.type == "tool_use":
    print("Claude wants to use a tool")
    print(last_content_block)
```